**What belongs in `name` versus `displayName`?**

*I want members to see "Sales Deck Builder". Putting that in `name` got my upload refused, and my blurb is about 700 characters.*

In a Claude Enterprise Plugins API upload, `name` is required and strict: lowercase letters from any alphabet, digits and hyphens, up to 64 characters. Uppercase letters, spaces, underscores and other punctuation are rejected. Your title belongs in `displayName`, which is capped at 64 characters, and `description` must shrink to 500 or fewer.

```json
{
  "name": "sales-deck-builder",
  "displayName": "Sales Deck Builder",
  "description": "Builds sales decks from account notes."
}
```

Save this as `.claude-plugin/plugin.json`. The upload must contain exactly one manifest, at that path.